**`validate.py` passed. File's guaranteed clean in PowerPoint now?**

No. The pptx skill in Anthropic's anthropics/skills repository warns that "A pass is not proof of a valid file". Its script `scripts/office/validate.py` does not catch everything PowerPoint repairs, and the skill's example is a chart element repeated past its limit, which passes validation.

Animations in templates need manual care too. When you delete an animated shape from a template slide, delete that slide's `<p:timing>` element as well. The slide's animations go away along with that element. If you leave `<p:timing>` in place, PowerPoint offers to repair the deck.